Helen administers her company's Claude API organization and keeps a spreadsheet of the vaults that teams use for credentials. The sheet drifts out of date whenever someone adds, shelves or removes one without telling her.

The Claude API's beta webhooks can keep that inventory current, because they define three vault event data types: `BetaWebhookVaultCreatedEventData` (`vault.created`), `BetaWebhookVaultArchivedEventData` (`vault.archived`) and `BetaWebhookVaultDeletedEventData` (`vault.deleted`). The value in parentheses is the `type` string of each.

All three carry the same identifiers: `vault_id`, which is the vault that triggered the event, plus `organization_id`, `workspace_id` and `id`. Helen's handler adds a row on `vault.created`, marks it on `vault.archived` and removes it on `vault.deleted`. It keys rows on `vault_id`, since `id` is deprecated, and groups them by `workspace_id`.